Readers of a ski conditions bot complain that it sometimes leans on stale pages. The developer plans to fetch each page again with a scraper just to find its date and headline.

No scraper is required, since Claude's web search tool on the Messages API returns that information. Inside the `web_search_tool_result` block, each `web_search_result` has four fields:

- `url`: the address of the source page
- `title`: the page's title
- `page_age`: when the site was last updated
- `encrypted_content`: encrypted content that must be passed back in multi-turn conversations

```json
{
  "type": "web_search_result",
  "url": "https://en.wikipedia.org/wiki/Claude_Shannon",
  "title": "Claude Shannon - Wikipedia",
  "encrypted_content": "EqgfCioIARgBIiQ3YTAwMjY1Mi1mZjM5LTQ1NGUtODgxNC1kNjNjNTk1ZWI3Y...",
  "page_age": "April 30, 2025"
}
```

The bot, which runs on `claude-opus-5-6`, can show `page_age` beside `title` and link to `url`. It should store `encrypted_content` untouched for when a skier asks another question.